The Marketing Material Self-Review Tool is a self-service tool that Anthropic's legal team built and pinned in Slack, as described in December 2025. Go-to-market employees paste in their content, and Claude analyzes it using a skill, meaning a file that contains the legal team's historical guidance and review framework. The tool identifies issues such as publicity rights concerns, overstated claims and statistical accuracy problems, and rates them low, medium or high risk. It suggests fixes before the marketer submits a ticket to the legal queue.